**Q: Who actually uses FlitIQ, and at what point in their work?**

According to its listing in the Claude marketplace, FlitIQ is an FMCSA carrier intelligence tool with three groups of users: brokers, shippers, and 3PLs (third-party logistics providers). The listing places its use ahead of the booking. These users turn to FlitIQ to vet motor carriers before they book a load. The plugin named FlitIQ — FMCSA Carrier Intelligence brings that vetting into Claude, where a user with a FlitIQ Pro or Team subscription can look up a U.S. motor carrier, check its CSA safety scores, and verify its insurance.